Specter, a company discovery and research plugin in the Claude marketplace, says in its listing that users can explore funding histories, talent moves, revenue and valuation estimates, and competitors. The revenue and valuation figures are described as estimates. This exploration takes place directly in Claude, using Specter's proprietary data and live signals on companies, founders and investors.